404 Not Found from the effective organization settings endpoint of Anthropic's Compliance API (`GET /v1/compliance/organizations/{org_uuid}/settings`) has four possible causes, and the response is the same for all of them:

* The organization is unknown.
* The organization ID is not a valid UUID.
* The organization is outside your parent organization's tree.
* Your parent organization does not have access to this endpoint.

Since the cases look alike, the status does not reveal whether an organization with that ID exists.